**Why disabling local Code sessions may not behave as configured**

Two surprises can affect local Code sessions in Claude Desktop on 3P (third-party). An MDM (device management) profile's value stops applying when a bootstrap server or the Admin Console delivers configuration, because the delivered configuration replaces it even without mentioning the key. The key therefore has to be set in the delivered configuration. Separately, a `true` in Claude Code's identically named managed setting stays in force when the desktop app's value is `false`. The key in both cases is `disableDesktopLocalSessions`.